# How to Stage a Payroll Run in Gusto with the payroll-prep Skill

These are the steps that the payroll-prep skill in Anthropic's small-business plugin (repository anthropics/knowledge-work-plugins) gives Claude when the payroll service Gusto is connected. Staging means writing the approved figures into the pending payroll without submitting it.

**1. Get explicit approval.** Nothing stages before the owner approves the run. Ahead of asking, Claude states the number of people, total hours, total gross, total cash leaving the account, the pay date and how many flags the owner chose to leave open.

**2. Find the payroll.** Call `list_payrolls` filtered to `processing_statuses: unprocessed`, with an `end_date` a few weeks ahead. The tool's date filter applies to the pay period, so a bare call can miss a period that has not ended yet. Take the result with the nearest check date.

**3. Read it.** Call `get_payroll` on that payroll.

**4. Populate the roster if needed.** A payroll whose roster is not yet materialized takes one empty `update_payroll` call to fill it before the real call.

**5. Write the figures.** Send the approved hours, PTO and any bonus lines with `update_payroll`. Its values replace what is there and do not add to it. A request such as "give Maria five more hours" means sending her new total, which the owner sees first as "40 → 45".

**6. Stop.** The skill leaves `run_payroll` alone. Submitting is the owner's action, taken in Gusto.

An owner who asks to skip step 1 is told once, with no lecture, that the gate stays because a wrong run cannot be taken back after direct deposit lands.